`/plugin marketplace add` is the Claude Code command to run first when using plugins from a plugin marketplace, which is a curated collection of installable Claude Code customizations. Anthropic gives its form as:

```
/plugin marketplace add user-or-org/repo-name
```

After running it, the user browses the plugins and installs them through the `/plugin` menu.